# Review questions: a person in the loop

These questions concern the Claude Agent SDK for TypeScript. Auto mode is the permission mode that applies a safety check to actions, `canUseTool` is the app's permission callback, and `AskUserQuestion` is the tool that Claude uses to put a question to the user.

**1. In one reply, Claude calls `AskUserQuestion` and then writes calls to Read and Edit. What runs before the user answers?**
Since 0.3.345, only read-only tools start before the answer, so Read may start and Edit does not.

**2. What happens to the Edit call after the answer arrives?**
It had not started, so it gets a skipped result.

**3. A user types "yes, go ahead" in reply to Claude's question. How can auto mode connect the two?**
The app sends the message with `origin: { kind: 'human' }`. Version 0.3.337 changed auto mode to read a message with that origin together with the question it answers.

**4. May a script that replies "yes" automatically use the same origin?**
No. The origin belongs only on text that a person typed.

**5. Auto mode's safety check isn't available in some setting. How can a person still approve actions there?**
Version 0.3.339 added the `askWhenAutoModeCannotCheck` option. With it, those actions are routed to `canUseTool`, and without it they are refused.

**6. An app's `canUseTool` is answered by code alone. Should it set that option?**
It should not. The option is meant to be set only if a person answers.